**Finding the most recently created service account**

To spot a service account that was just added to an organization, look at the top of the list: the Claude API sorts service accounts by when they were created and puts the newest ahead of the older ones. The oldest accounts end up on the last page of results. This ordering belongs to the List Service Accounts endpoint, called as `GET /v1/organizations/service_accounts` with an `org:admin`-scoped OAuth access token rather than an Admin API key.